**My ingestion job crashes on some `trusted_device_revoked` records because `trusted_device_id` is missing. Shouldn't it always be there?**

No, that field is optional on this activity. In the Compliance API feed (`GET /v1/compliance/activities`), `trusted_device_revoked` covers two cases, and each uses a different field.

When a single device was removed, `trusted_device_id` is set to its identifier, such as "tdev_...", and `revoked_count` is absent. When a security action removed all of the user's trusted devices at once, `revoked_count` is set to the number of devices removed and `trusted_device_id` is absent.

Both fields are also nullable. Have your job read `trusted_device_id` for single removals and fall back to `revoked_count` for bulk ones.